Administrators and the server API key have full reach over Files API files on a self-hosted Claude Managed Agents server: both can reach every file. The Files API, in preview on self-hosted servers, lets clients upload an image or document once and refer to it by ID. Access to those files depends on the role, and people with the `developer` or `user` role get narrower access.